**Claude Security GitHub Action, gateway speaks Bedrock, Vertex or Foundry protocol. Which inputs?**

Keep `model_base_url` and add the inputs for the protocol:

- **Amazon Bedrock:** `use_bedrock: "true"` and `aws_region`.
- **Google Cloud:** `use_vertex: "true"`, `vertex_project_id` and `vertex_region`, with the URL ending in `/v1`.
- **Microsoft Foundry:** `use_foundry: "true"`.

A Google Cloud gateway looks like this:

```yaml
        with:
          model_base_url: https://{your-gateway}/v1
          model_auth_token: ${{ secrets.MODEL_GATEWAY_KEY }}
          use_vertex: "true"
          vertex_project_id: your-project-id
          vertex_region: global
```

The gateway's key, `model_auth_token`, is required for a Google Cloud gateway. With another provider you can omit it, but then your provider's own credential goes to the gateway.